# The new version of Claude projects

The new version of Claude projects is in public beta on Team and Enterprise plans. A user describes what needs to be done in one conversation. Claude starts a thread for each piece of that work, runs the threads in parallel, and reports back with whatever needs the user.

## What threads have in common

All threads in a project share the project's instructions. Cloud threads also start with the project's memory. The project's files are kept in Context. A new project is private to the user who creates it, and new projects aren't shared with other members of the organization.

## Which seats work

| Plan | Seats that work with the new projects |
|---|---|
| Team | Every seat |
| Enterprise | Premium seats, Standard seats, and usage-based seats other than Lite |

A Lite seat on an Enterprise plan is therefore outside the supported set.

## New and classic projects together

Projects on the earlier version are called classic projects. They stay where they are when an organization turns on the new version, and both kinds show in the same list.

Users can also keep creating classic projects. The New project dialog in chat or Cowork has a Project coordinator option, which is on by default when Projects is on for the organization. A user who turns Project coordinator off in that dialog gets a classic project instead of a new one.